An intern on a transcription team hits two errors in one afternoon: the compiler refuses to create an object of her listener class, and it says a video data type is not fully known.

The Zoom plugin's guide to Zoom Windows SDK build errors, in Anthropic's knowledge-work-plugins repository, explains both patterns. "cannot instantiate abstract class" means a pure virtual method, one marked `= 0` in the SDK header, has no implementation. She should check the header for all such methods and implement every one. "incomplete type" means only a forward declaration is available, so the header with the full definition must be included. For instance, `rawdata/rawdata_renderer_interface.h` contains only this:

```cpp
class YUVRawDataI420;  // Forward declaration only!
```

The full class lives in `zoom_sdk_raw_data_def.h`, so her renderer delegate header needs `#include <zoom_sdk_raw_data_def.h>`.